Three everyday decisions in a Claude application have to be made before a request leaves: whether it fits the team's rate limit and cost plans, which model should receive it, and whether the prompt is at its target length. None of them can be settled well without the request's size. Claude Platform supplies that size ahead of time, as an estimated number of input tokens, through its token counting feature, exposed in the API as `messages/count_tokens`.